**A warning before a worktree removal throws away work**

Removing a git worktree can discard the work inside it. For people using Claude Code in VS Code, the December 3, 2026 release added advance notice of that loss, shown at the point where they are asked to approve the action. The warning arrived with Claude Code 2.1.336 as an improvement to the VS Code extension's permission prompts.